Priyanka is building a math tutoring chat for a homework app with Claude on Amazon Bedrock. She wants Claude to act as a tutor from the very first student question. Her current trick is to start each conversation with a fake user turn explaining the job, and she worries about how it mixes with what students actually type.

The fake opening turn is unnecessary. A system prompt, which is guidance given separately from user messages, is processed before any user messages in the conversation. Claude therefore knows which role to adopt before it sees student input. Priyanka moves the job description into the top-level `system` parameter of the `converse` call in Python:

```python
system_prompt = "You are a math tutor. Your job is to help students with homework questions."

response = client.converse(
    modelId=model_id,
    messages=messages,
    system=[{"text": system_prompt}]
)
```